A `tool_addition` block defines a tool inside a Claude API conversation under the `inline-tools-2026-09-15` beta. It goes in an appended `role: "system"` message, and its `tool` field has this shape:

```
{"type": "tool_definition", "definition": {...}}
```

The `definition` object holds the full entry that would otherwise sit in the `tools` array: the name, the description and the `input_schema`. The counterpart is the `tool_removal` block, which withdraws a tool by reference and is likewise delivered in an appended `role: "system"` message.